**Three mappings compared: filing labels and model labels**

The 3-statement-model skill in the model-builder plugin of Anthropic's anthropics/financial-services repository includes an SEC filings reference that translates 10-K and 10-Q line items into model rows, one table per statement.

*Income statement (Consolidated Statements of Operations)*

| Filing | Model |
|---|---|
| Net revenues / Net sales | Revenue |
| Cost of goods sold | COGS |
| Selling, general and administrative | SG&A |
| Depreciation and amortization | D&A |
| Interest expense, net | Interest Expense |
| Income tax expense | Taxes |
| Net income | Net Income |

*Balance sheet (Consolidated Balance Sheets)*

| Filing | Model |
|---|---|
| Cash and cash equivalents | Cash |
| Accounts receivable, net | AR |
| Inventories | Inventory |
| Property, plant and equipment, net | PP&E (Net) |
| Total assets | Total Assets |
| Accounts payable | AP |
| Short-term debt / Current portion of LT debt | Current Debt |
| Long-term debt | LT Debt |
| Retained earnings | Retained Earnings |
| Total stockholders' equity | Total Equity |

*Cash flow statement (Consolidated Statements of Cash Flows)*

| Filing | Model |
|---|---|
| Net income | Net Income |
| Depreciation and amortization | D&A |
| Changes in accounts receivable | ΔAR |
| Changes in inventories | ΔInventory |
| Changes in accounts payable | ΔAP |
| Capital expenditures | CapEx |
| Proceeds from issuance of common stock | Equity Issuance |
| Proceeds from / Repayments of debt | Debt activity |
| Dividends paid | Dividends |

Net Income and D&A appear in both the income statement and cash flow tables. Two checks in the reference's checklist tie the statements together, and both are run for each year: income statement Net Income must equal the Net Income that starts the cash flow statement, and balance sheet Cash must equal the cash flow statement's Ending Cash.